**Seeing how many background sessions are waiting**

Without opening agent view (in research preview), you can tell from a regular Claude Code session whether background sessions need your input. The footer reads `← 2 agents` when two are waiting, and past 99 it reads `← 99+ agents`. With the terminal focused, the number updates roughly every ten seconds, and it updates at once when focus comes back. This waiting count isn't displayed in screen reader mode. It occupies the spot where a newly opened `claude` session shows, for ten seconds, the hint `← for agents`.